Mechanics using a car-parts lookup tool suddenly get no answers. In the logs, the developer finds that Claude's Messages API is returning status 503 with an unfamiliar code, `cmek_key_unreachable`, and begins hunting for a bug in the request.

The code points elsewhere. The tool's Claude Platform workspace has a customer-managed key (CMEK), an encryption key kept in the company's own key management service, such as AWS KMS. A 503 with `cmek_key_unreachable` means that service can't be reached. The problem may be older than the first error, since requests can keep succeeding for up to an hour.

The remedy is to restore access to the key management service. These failed requests can be retried, so the tool can send them again. Organizations get CMEK through Enterprise Frontier Safeguards, currently in beta, or through Enterprise Data Controls.